To let people turn their creations into interactive, AI-powered apps, Anthropic made it possible on June 25, 2025 to embed AI capabilities directly inside what they build with Claude. The creations in question are called artifacts. The same announcement gave them a home of their own, a dedicated space in the Claude app where users view their artifacts.